**Subagents for repeated jobs in Claude Code**

In Claude Code, a subagent is a helper that works inside a single session, with a context window and tool limits of its own. Its definition is a markdown file in `.claude/agents/` that states three things: a name, a description of when to use it, and which tools it may touch. Anthropic's AI-native SDLC playbook (August 2026) advises turning jobs that recur into subagents and committing the definitions to git so the team shares them.

The playbook offers three examples. A code simplifier strips needless complexity once the main agent has finished. A verifier runs the app and checks its behavior. A researcher explores the codebase and reports back, which spares the main context from being flooded.

The verifier is written out in full as `.claude/agents/verifier.md`:

```
---
name: verifier
description: Runs the app and checks the change works before the session
  reports done
tools: Bash, Read
---
Start the app with make run. Exercise the changed behavior and the two
nearest neighboring flows. Report what you ran, what you saw, and any
behavior that does not match plan.md. Do not fix anything; report only.
```

Its tools are limited to `Bash` and `Read`, and its instructions end by forbidding repairs.

A verifier like this is a different thing from a feedback loop, meaning the checks that a session runs on its own work. The loop repeats throughout a task, as often as the work demands. The verifier is one way to package the final check: it opens a fresh context window once the session believes it is done, so the assumptions that produced the code do not color the verdict.